A help-desk product receives Claude's replies piece by piece and then stores each finished reply with its ticket. Its TypeScript, Ruby and Java services each contain home-made code that rebuilds the response from the pieces.

Each Anthropic SDK listed here includes a message-accumulation helper for this job. It collects all the events of a Messages API stream into the complete `Message` object:

| SDK | Helper |
|---|---|
| Python | `stream.get_final_message()` |
| TypeScript | `stream.finalMessage()` |
| Ruby | `stream.accumulated_message` |
| C# | `.Aggregate()` |
| Go | `message.Accumulate()` |
| Java | `MessageAccumulator` |
| PHP | `MessageAccumulator` |
| Rust | `.accumulate()` |

The help-desk team can replace its custom code with `stream.finalMessage()` in TypeScript, `stream.accumulated_message` in Ruby, and `MessageAccumulator` in Java. The result is identical to the `Message` that the SDK's non-streaming create call returns.